The organization webhook errors are the first reference for a platform offering Enterprise Frontier Safeguards (EFS) on Claude Platform when registering a webhook endpoint returns a 403 or 404 error. The platform compares the error it received with those documented errors. If they don't explain it, the platform asks its Anthropic account team.